Validating Claude's tool arguments against a JSON Schema is permitted in a HIPAA workload on Claude Platform, provided the schemas themselves hold no protected health information (PHI). Any PHI has to stay in prompts and responses, which HIPAA safeguards cover, and out of every tool schema definition. The HIPAA-eligible feature that performs this validation is strict tool use, switched on per tool with `strict: true`.